Sunset Boulevard, a warm and vibrant theme in Anthropic's theme-factory skill, comes with a list of recommended uses. Under the heading "Best Used For," its file in the anthropics/skills GitHub repository names five: creative pitches, marketing presentations, lifestyle brands, event promotions and inspirational content.